Shop by Razorpay, a Claude marketplace listing for shopping with Indian merchants, supports four shopping actions: browsing, comparing, adding to cart and checking out. The checkout step takes place on Razorpay's hosted checkout pages. Razorpay's listing calls those pages secure, in the words "Browse, compare, add to cart, and check out via Razorpay's secure hosted checkout pages."